A weather-data startup has two Anthropic organizations: a Claude Console one for its forecasting backend and a Claude Enterprise (claude.ai) one for staff. Its developer wants one script to sort people in both into teams and reaches for the Console admin key.

Only the Enterprise half is possible. Groups, the Admin API resource at `/v1/organizations/rbac_groups` with its `/members` subpaths, exist for Claude Enterprise organizations and are not available to Claude Console organizations. The two organization types also authenticate with different Admin API keys.

The script needs an Enterprise Admin API key whose scope matches each request. `GET` calls on groups require `read:rbac_groups`, and a key with the read-only `read:org_audit` scope can make them too. `POST` and `DELETE` calls, such as creating a group or adding a member, require `write:rbac_groups`.